**Editor's markup: four corrections to a wiki entry on the Claude Files API**

A draft wiki entry describes the Files API, the Claude Platform feature for uploading a file once and reusing it by `file_id`. Four of its sentences need replacing.

**Draft:** "On Google Cloud, uploaded files work only in Messages requests."
**Correction:** Claude Models on Google Cloud (Anthropic managed) offers two ways to use them. The Messages API is Available there and Managed Agents is Available too, each on all models.

**Draft:** "Managed Agents can use uploaded files on any platform that has the Files API."
**Correction:** Three platforms list that pairing: the Claude API, Claude Platform on AWS, and Claude Models on Google Cloud (Anthropic managed), with no restriction on the model. On those platforms a session can mount uploads read-only under `/mnt/session/uploads`. Microsoft Foundry (hosted on Anthropic) has the Files API, but Managed Agents is not listed for it there.

**Draft:** "A file is removed as soon as the request that used it completes."
**Correction:** Using a file does not end its retention. A developer ends it in one of two ways, by deleting the file explicitly or by letting it run to its configured expiration. The Files API is not eligible for zero data retention.

**Draft:** "The Files API is stable, so it is HIPAA eligible."
**Correction:** Release status and data handling status are separate. The feature is stable, yet the HIPAA status for `/v1/files` is "Not eligible", which means the Files API does not qualify when a developer needs HIPAA coverage.